The `ncr-writeup` skill in Claude for Manufacturing splits its output by customer but groups it by part. When suspect parts shipped to multiple customers, it prepares separate containment and a separate notification for each customer, and it never merges them. When one part has multiple defects, it writes a single nonconformance report (NCR) with multiple findings instead of several NCRs. The exception to that second rule is a customer template that requires otherwise.